A large diff can leave a Claude Approvals classifier without an answer, and making the pull request smaller is the fix to try. Claude Approvals is the GitHub check that shows whose approval a pull request still needs. There is a limit to how much a single classifier run can read. When that is the cause, **Classifier results** in Claude's comment on the pull request reports that a run had more to read than one run can handle.